# Forum thread: "My event handler never fires, but the session isn't doing anything"

**Question.** I use Claude Managed Agents (beta) with a self-hosted environment and the TypeScript `EnvironmentWorker`. After I attached a memory store, new sessions turn `idle` moments after my worker claims them. My code watches session events for errors and sees none. Is my handler broken?

**Accepted answer.** Probably not. Check the stop reason. If it is `requires_action`, you are likely seeing a memory store that couldn't be mounted at claim time. The worker responds by failing the work item (the unit of work it claimed from the queue), and the session emits no error event, so your handler has nothing to catch.

Mount failures and background-sync failures go to the worker's log and are never reported to the session. Open that log and search for these:

- `something already exists at the memory store's path` means a killed worker left its directory on disk. Remove the named directory, knowing that unsynced edits inside it go with it.
- `cannot create the memory store's folder` means the worker user can't write under `/mnt/memory`. Make that path writable for the user.

Repairing the host is half of the job. Afterwards, send the session a `user.interrupt` event. That puts its work back on the queue, and whichever claim comes next tries the mount again.

**Follow-up.** Can I send the interrupt first and look at the host later?

**Reply.** Do it in the other order. The interrupt triggers another mount attempt but changes nothing on your machine, so the leftover directory or the missing permission has to be dealt with before you send it.